Reacting to events in an embedded Zoom meeting calls for a different method depending on which view of the Zoom Meeting SDK for Web is in use. With the Promise-based Component View, which can sit in any container, events are handled through `on()` and `off()`. With the callback-based Client View, which takes over the full page, the method for events is `inMeetingServiceListener()`.